**I'm polling `updated_at` on our connectors to catch when someone changes tool permissions. Why doesn't it move?**

It doesn't track that change. In the Claude Connectors API (beta, Claude Enterprise only), `updated_at` marks the last change to a connector's name, URL or other settings, and setting a tool restriction by itself leaves the timestamp as it was. The current restrictions are in the connector's `tool_policies` array, so compare that field between polls instead.

The companion field `updated_by` identifies who last changed the connector's own settings, as a `user_actor` (a member) or an `api_actor` (an Admin API key). It stays null until someone makes such a change, and it is also null when Anthropic made the most recent one.